A subtitle-timing tool runs on Claude Haiku 4.5, and a reviewer flagged its hard-coded reasoning allowance as outdated. Should it be removed?

It should stay for now. A fixed budget in `budget_tokens`, called extended thinking, is meant for models where adaptive thinking (the newer mode, tuned with `output_config.effort`) isn't available. Claude Haiku 4.5 and Claude Opus 4.5 have only extended thinking, so this Python SDK request is correct as written:

```python
client = anthropic.Anthropic()

response = client.messages.create(
    model="claude-haiku-4-5-20251001",
    max_tokens=16000,
    thinking={"type": "enabled", "budget_tokens": 10000},
    messages=[{"role": "user", "content": "Split this 90-character line into two captions."}],
)
```

Keep `budget_tokens` until the tool moves to a model that has adaptive thinking. Anyone doing the same on Claude Opus 4.5 should note that the model itself is deprecated, with a retirement date and a replacement. On Claude Opus 4.6 and Claude Sonnet 4.6 the budget works but is deprecated.